An executive assistant connects a calendar app to Zoom so she can manage her director's meetings. The app is blocked, and its support agent needs to know what to tell her.

The app's log shows HTTP 403 with this body:

```json
{
  "code": 3001,
  "message": "Authenticated user has not permitted access to the targeted resource."
}
```

According to the common-errors reference in the Zoom plugin, a partner-built plugin in Anthropic's knowledge-work-plugins repository, this message means the user has not authorized shared access permissions for the app. The solution is to direct the user to Zoom's support article "Allowing Apps Access to Shared Access Permissions", at https://support.zoom.us/hc/en-us/articles/4413265586189.

The message text identifies the case, because code `3001` also appears with "This user is not allowed to access this resource.", which points to roles and admin-level scopes instead. Here the agent sends the assistant the article link.